**One PHP app, one Ruby app: do they change the same way?**

*I maintain a PHP storefront and a Ruby worker that both call Claude. Will their API key headers match after I move them to API version `2026-10-21`?*

They follow the same pattern. In both Anthropic SDKs, the main client and the AWS client now send the key as `Authorization: Bearer <key>`.

| Client | PHP | Ruby | Header |
|---|---|---|---|
| Main | `Anthropic\Client` | `Anthropic::Client` | `Authorization: Bearer` |
| AWS | `Anthropic\Aws\Client` | `Anthropic::AWSClient` | `Authorization: Bearer` |
| Foundry | `Anthropic\Foundry\Client` | `Anthropic::FoundryClient` | `x-api-key` |
| Bedrock Mantle | `Anthropic\Bedrock\MantleClient` | `Anthropic::BedrockMantleClient` | Already a bearer token |

The change covers the key argument (`apiKey` in PHP, `api_key:` in Ruby) as well as the environment variable, which is `ANTHROPIC_API_KEY` for the main client and `ANTHROPIC_AWS_API_KEY` for the AWS one.